The Zoom Video SDK on Windows delivers its callbacks through Windows messaging, as the Zoom plugin for Claude explains. An event occurs, such as a user joining or video starting, and the SDK posts a message to the thread's message queue. The application's message loop then retrieves that message with `PeekMessage` or `GetMessage` and dispatches it, and only then does the callback fire. An application that never processes those messages never sees its callbacks run.